**`BetaManagedAgentsBedrockSessionAgent`**

`BetaManagedAgentsBedrockSessionAgent` is an object in the beta Claude Managed Agents API for Amazon Bedrock. It holds the resolved `agent` definition for a `session` on Amazon Bedrock. The definition is a snapshot, meaning it records the `agent` as it stood at the time the `session` was created.